Noor raised the wait time for a sluggish server by adding a block at the bottom of her SSH config, yet Claude Desktop still times out as quickly as before. A catch-all block near the top already sets a shorter value.

For Claude Desktop SSH connections, `ConnectTimeout` goes in the remote machine's `Host` entry in `~/.ssh/config` on your computer. If the **SSH host** field holds `user@hostname`, name the entry `Host hostname`. Order matters: `ssh` uses the first value that it finds for a host, so keep the entry above any `Host *` entry that sets `ConnectTimeout`.

```text
Host devbox
  ConnectTimeout 120

Host *
  ConnectTimeout 30
```

Noor moves her block above `Host *`, as shown here for an **SSH host** of `alice@devbox`. To finish, she quits and reopens Claude Desktop.